`resources` accepts one `github_repository` entry per repository, so a Claude Managed Agents (beta) session can mount a frontend and a backend codebase at once. Every entry states its own `url`, `mount_path` and `authorization_token`. This PHP array is the value passed as `resources` to `$client->beta->sessions->create`, with the repositories mounted at `/workspace/frontend` and `/workspace/backend`.

```php
$resources = [
    [
        'type' => 'github_repository',
        'url' => 'https://github.com/org/frontend',
        'mount_path' => '/workspace/frontend',
        'authorization_token' => 'ghp_your_github_token',
    ],
    [
        'type' => 'github_repository',
        'url' => 'https://github.com/org/backend',
        'mount_path' => '/workspace/backend',
        'authorization_token' => 'ghp_your_github_token',
    ],
];
```